A market-research agent built in Ruby lets Claude Opus 5.6 call tools to gather data on competitors. The developer wants to give the job a token allowance, and so far has only written "keep this to about 64,000 tokens" into the prompt.

Task budgets, a beta feature of the Claude API, express that allowance as a request setting. In the Anthropic Ruby SDK the budget lives inside `output_config` under `task_budget`, with `type: :tokens` and a `total`. The request needs the beta header `task-budgets-2026-03-13` in `betas:`, and since `betas:` is only valid on `client.beta` methods, the call is `client.beta.messages.create`.

```ruby
response = client.beta.messages.create(
  model: :"claude-opus-5-6",
  max_tokens: 16000,
  output_config: { task_budget: { type: :tokens, total: 64_000 } },
  tools: [...],
  messages: [...],
  betas: ["task-budgets-2026-03-13"]
)
```

The request still sets `max_tokens` as a separate parameter alongside the budget.